Threshold compaction, the automatic summarizing of older context at a token trigger, has this data handling status on Claude Platform: eligible for zero data retention, with restrictions that apply to Covered Models, and not eligible for HIPAA. Its server-side results are returned in the API response and round-tripped statelessly. The applicable endpoint is `/v1/messages` with `context_management`, and the feature is in beta on select models.